A portfolio manager at a drug developer has several tools switched on in his workspace, but he wants the forecast to use only his company's literature lookup. He asks whether the other tools will get used simply because they are there.

The Clinical Trial Forecast skill, published in Anthropic's anthropics/life-sciences repository, tells its sub-agents (the separate agents that carry out each step) not to do that. Outside tools are quoted in each sub-agent's brief under the words "Data access the person allowed". They can be a registry or literature connector of the person's organization, or the task's web search and web fetch, and only where the person said their organization permits them for this work.

The instruction is to use exactly those tools and no other, even if the sub-agent has more. With only the literature connector allowed, the rest are to stay unused.